**Prefill support by Claude model**

Prefill, a final `assistant` message in a Claude API request, has two possible outcomes. Claude 4.6 and later models reject it, and so does Claude Mythos Preview. Other models, such as Claude Opus 4.5 and Claude Haiku 4.5, have the request served, but with thinking off. On those models prefill and thinking therefore don't occur in the same response.